Allowing an app gives Claude all of that app's abilities, so files in any location on the Mac could be altered or deleted, and not every action is reversible. Screenshots are captured along the way and stored with the conversation, whether or not the Mac is locked. Content on screen may also hold instructions planted to mislead Claude, a problem known as prompt injection. Errors are possible and safeguards are imperfect. These warnings apply to computer use in Claude Duet for Mac, a beta feature that is off by default.